An agent returning screenshots or zoom images to Claude's computer use or browser use toolsets must shrink them itself, because the API answers an over-limit `tool_result` image with a validation error. Other oversized images are treated differently. By default they are reduced, with proportions intact, to the biggest size that satisfies the model's long-edge and visual-token limits (a visual token is a 28×28-pixel patch), and this bounds their cost. A developer who would rather get an error than a reduced image in those cases sets the `transformations` field on the image block.